When a deal moves, the CRM updates. The weekly report compiles itself, and product documentation changes in step with the product. Anthropic offers these as examples of recurring tasks set to run automatically, relieving a load that lands mostly on the founder at a lean startup. That load also includes scheduling, publishing content and tracking compliance requirements, and Anthropic calls it a significant tax on time and attention. "The founder's playbook: Building an AI-native startup" names the remedy workflow automation, an "on-demand, automated ops team."